Utility scripts earn their place in an Agent Skill on Claude Platform even when Claude could write the same code itself. A utility script is a ready-made executable, such as `fill_form.py` for applying field values to a PDF, packaged with the Skill's instructions. It brings four advantages. It is more reliable than generated code. It saves tokens, because the code need not be included in context. It saves time, because nothing has to be generated. It also ensures consistency across uses of the Skill.